`claude-lock.json` is the file in which `ant apply` remembers which resources your files became. Thanks to it, editing an agent file and running `ant apply` again publishes a new version of the same agent. Anthropic's claude-quickstarts repository ignores this lockfile because every reader creates their own resources, but the README of its docker-memory demo says to commit it in a project of your own.